**`client.beta.agents.versions.list`** lists the versions of one agent in the beta namespace of the Anthropic TypeScript SDK. Its first argument is the agent ID, followed by a parameters object. The request is GET /v1/agents/{agent_id}/versions, and the return type is `BetaManagedAgentsAgentsPageCursor`. That is also the type returned by `client.beta.agents.list`, the method that lists agents.

```ts
client.beta.agents.versions.list(agentID, { ...params })
// GET /v1/agents/{agent_id}/versions -> BetaManagedAgentsAgentsPageCursor
```